**Q: Who owns `Transcript` and `Tool`: Anthropic or Apple? I never know which docs to open.**

Apple does. In an app built on Claude for Foundation Models (the beta Swift package), `LanguageModelSession`, `@Generable`, `Transcript` and `Tool` are part of Apple's Foundation Models framework, so look them up at https://developer.apple.com/documentation/foundationmodels. The Messages API that the package calls underneath is described in the Claude API reference. Types such as `ClaudeLanguageModel`, `ClaudeModel`, `AuthMode` and `ClaudeServerTool` come from Anthropic's package. In this line, the session class and the `Tool` protocol that `FindRestaurantsTool` conforms to are Apple's, while `model` can be a `ClaudeLanguageModel`:

```swift
let session = LanguageModelSession(model: model, tools: [FindRestaurantsTool()])
```